**Q: In the OpenAI Agents SDK I call `await Runner.run(agent, msg)` and read `result.final_output`. What takes its place on the Claude side?**

`ClaudeSDKClient` does, in the Python Claude Agent SDK. It is an async context manager: open it with your `ClaudeAgentOptions`, send the message with `.query(msg)`, then iterate over `.receive_response()`. Where `Runner.run` hands back one result object, this gives you events as they arrive, so every tool call, every text block and the final result appear in order.

```python
from claude_agent_sdk import ClaudeSDKClient

async def run_claude(msg, options):
    messages = []
    async with ClaudeSDKClient(options=options) as client:
        await client.query(msg)
        async for event in client.receive_response():
            messages.append(event)
    return messages[-1].result
```

The last event is a `ResultMessage`, and its `.result` is the counterpart of `final_output`.